**How long Claude keeps a `tools/list` response**

The `tools/list` response, in which an MCP server names the tools that a Claude connector offers, can be kept by Claude for an account for up to about six hours. This matters when a server shows a new file transfer tool (an experimental feature) only to test accounts. Add each test account on your server before it connects to the connector. An account that connected first can wait that long before the new tool appears.